A delivery of `user_profile.program_status_updated`, an organization webhook event available only on Claude Platform, means that a customer's Enterprise Frontier Safeguards (EFS) status might have changed. A platform that offers EFS to its customers takes the ID in `data.user_profile_id`, retrieves that user profile, and bases its response on the profile's `programs.efs` field, which C# and Go spell `Programs.Efs`. The status on the retrieved profile can be newer than the event that prompted the lookup.